**Q: Am I right that a SaaS vendor's "we won't train on your data" promise can be hollow if the model provider underneath has different terms?**

Yes, and the `vendor-ai-review` skill in Anthropic's claude-for-legal repository uses that very case. The skill views an AI product as a stack of layers, with the SaaS application as layer 1 and the model provider as layer 3. It treats every handoff between layers as a flow-down risk, which is the risk that a commitment made to you is never passed on to the companies further down. In the skill's words, a layer 1 commitment "means nothing if layer 3's terms say otherwise and layer 1 never flowed the commitment down." Both conditions matter: conflicting provider terms, and no flow-down by the SaaS vendor.